Debugging a stubborn login failure, Sofia changed her team's Model Context Protocol (MCP) server to dump whole request objects into the diagnostics it sends to clients. The dumps include a password and a customer's name, and she is about to merge the change.

MCP Logging, which carries structured log messages from servers to clients, prohibits this. Log messages MUST NOT contain credentials or secrets, personal identifying information, or internal system details that could aid attacks. The password and the name both have to go before anything is sent.

Implementations SHOULD also rate limit messages, validate all data fields, control log access, and monitor for sensitive content. Sofia can replace the raw dump with selected, validated fields and watch the output for leaks. Logging is deprecated as of protocol version `2026-07-28`, and existing implementations SHOULD migrate to `stderr` for stdio transports or to OpenTelemetry.